Moving an AWS account, Google Cloud project, or Azure subscription from one Anthropic organization to another isn't a self-service action, and neither is removing its link. Anthropic alone can do these things. The account also can't be linked to two organizations simultaneously, since the limit is one at a time. These rules govern every linked cloud account on Claude Platform and are worth planning for before linking.